To have Claude Code run your own script for the bar at the bottom of its interface without using the `/statusline` command, edit a settings file directly. Either user settings (`~/.claude/settings.json`) or project settings will work. The entry needs a `type` of `"command"` and a `command` value, which can be the path to a script or a shell command written inline. Both keys go inside a field named `statusLine`:

```json
{"statusLine": {"type": "command", "command": "~/.claude/statusline.sh"}}
```